**Q: I've finished filtering cells in my scRNA-seq data. Do I filter genes too, and at what cutoff?**

Yes. The scverse QC guidelines in the single-cell-rna-qc skill, part of the bio-research plugin in Anthropic's knowledge-work-plugins repository, recommend removing genes detected in fewer than 20 cells, and doing so after cell filtering. The guidelines chose 20 because it balances noise reduction with information retention. The cutoff has a cost: it may drop very rare markers. If you are studying rare cell populations, the guidelines suggest lowering it to 10 cells, so that a gene needs to be detected in only 10 cells to stay in the dataset.